Following the provider setup examples, an SRE named Tomasz added `ANTHROPIC_MODEL` to his runner's container spec so that every session would use one model on Amazon Bedrock. Sessions ignored it. He tried `ANTHROPIC_DEFAULT_MODEL` next and got the same result.

Neither variable can work here. In Claude Code self-hosted environments (public beta on Team and Enterprise plans), the runner is the process you deploy to execute cloud sessions, and it removes `ANTHROPIC_MODEL` and `ANTHROPIC_DEFAULT_MODEL` from the environment it passes to them. That happens even though the providers' examples set `ANTHROPIC_MODEL`.

For sessions on Amazon Bedrock or Google Cloud's Agent Platform, Anthropic's control plane sends each session's model. When a session starts without one, Claude Code uses its default for the provider. What Tomasz can still influence from the runner is what an alias such as `opus` resolves to, using the provider's per-family pinning variables.